A continue request in a Claude API message thread (beta) is one with `"thread": {"type": "continue", "previous_message_id": "<previous id>"}`. Its `messages` list holds only what is new since the previous response. Usually the list begins with a `user` message. That message contains either the next user turn or the `tool_result` blocks answering a `tool_use` from the previous response.